**What `usage.fallback_credit` covers and when it arrives**

`usage.fallback_credit` reports the outcome when a retry redeems a fallback credit token, which Claude Platform can issue with a refusal so that another model can be tried without paying to cache the conversation twice. The feature is in beta, and `fallback-credit-2026-07-01` is the beta that provides this object. Its contents describe the one response that carries it and no other. A streamed response delivers it twice, first in `message_start` and later in the final `message_delta`.